**Why some Claude API integrations replay reasoning without trouble**

An integration that resends its earlier content unchanged, with no direct or indirect alteration, can replay `thinking` blocks to Opus 5.5, Claude Fable 5.1 or Claude Haiku 5.5 and see no effect from verification. On every returning transcript, the Claude API derives a fresh record of the `system` prompt, the set of `tools` and the messages ahead of each block, using the request it received. That fresh record must equal the one held in the block's `signature`, and untouched history satisfies it. This comparison is the preserved-thinking check, which applies to these and the other preserved-thinking models.